The Claude API skill supplies Claude with up-to-date API reference material, SDK documentation and best practices for eight programming languages. It is an Agent Skill, meaning a package of instructions and resources that Claude draws on when relevant, and Anthropic publishes it as open source. There are two ways to get it: it comes bundled with Claude Code, and it can be installed from Anthropic's skills repository at https://github.com/anthropics/skills.